A response made of `rbac_group_id`, `user_id` and the type `rbac_group_member_deleted` means a person has left a Claude Enterprise group and still belongs to their organization. In the Python SDK, adding and listing members put the group ID first, but the call behind this response leads with the user ID and passes the group as a keyword. It is `members.remove`, which requires `write:rbac_groups`, returns 404 if the user is not in the group, and fails with 400 on `scim` groups:

```python
client = anthropic.Anthropic()
group_id = "rbac_group_01UvWxYzAbCdEfGhIjKlMn"

client.beta.organization.rbac_groups.members.remove(
    "user_01AbCdEfGhIjKlMnOpQrSt", rbac_group_id=group_id
)
```